`arlo-meeting-assistant` is an official Zoom sample of a meeting assistant powered by RTMS, Zoom's Real-Time Media Streams. The partner-built Zoom plugin in Anthropic's `knowledge-work-plugins` repository lists it under the Zoom Apps SDK. Two related samples sit in the list's RTMS table: `rtms-meeting-assistant-starter-kit`, a meeting assistant starter kit, and `zoom_rtms_langchain_sample`, which uses LangChain with transcripts to produce action items.